Repository skills in Claude Managed Agents (beta) are skills loaded from `.claude/skills` in a GitHub repository mounted on a session. They are agent instructions, which places the mounted repository inside the agent's trust boundary. Anyone able to commit to it can add or alter a skill, whether through a merged external pull request, a compromised dependency, or ordinary contributor access. The platform loads the skill at session start with no review step, and session tools such as `bash` and `web_fetch` give its instructions real reach.